**Is the message still flagged, current, and listed?**

Ask three things about a message that the Safety Cases API won't return: whether any of your Safety Cases lists it, whether it is still flagged, and whether it has expired. The questions are the same on Claude Models on Google Cloud (Anthropic managed), Claude Platform on AWS, and Claude Platform. An unlisted, unflagged, or expired message can make the read return a 404 that lasts.